**Newbie here. When I read "$4.78 per attempt" for Claude Opus 5.5 in Anthropic's subagent coding benchmark, how was that dollar figure computed?**

It is a token cost. For the 134-task benchmark on Claude Managed Agents, which compared Claude Opus 5.5 alone with Claude Opus 5.5 plus Claude Haiku 5.5 subagents, Anthropic priced tokens at list prices with 5-minute prompt caching. Each request was priced on its own prompt length under long context pricing, where prompt length can affect the rate. Session runtime is excluded, so the figure is not a complete session bill. The $4.78 USD is for Claude Opus 5.5 alone at `medium` effort. The evaluation set no thinking option, which left thinking at its default: on, with the model choosing when to think.